**Switching telemetry on or off for console-managed Claude Desktop on 3P**

To stop or allow crash reporting or product analytics in Claude Desktop on third-party (3P), first check where the devices get their configuration, because the control differs by source. If the organization configures its apps through the Enterprise Admin Console, the administrator changes each telemetry category in the console itself. The place to do it is the page named **Telemetry & updates**. These switches govern the app's telemetry and do not change how the inference provider handles conversation content.